Every quarter, a seed wholesaler's developer posts a reminder asking staff not to give Claude discontinued product sheets, and every quarter the sheets get attached anyway. He wants code to make that decision at upload time.

File checks fit. They are a beta feature for Claude Enterprise organizations: when a member makes a covered upload on claude.ai, Anthropic sends the file's details to the organization's AI security server, which allows or denies it before the file is stored or reaches Claude. He would put the product-sheet rule in that server.

Two limits shape the plan. Only some uploads are covered, and the check is not a hard boundary, because a member who sets out to get around it can do so. Availability also varies: some organizations, such as those on a HIPAA-ready Enterprise plan, can't use file checks.